AWS PrivateLink is an option for customers of Claude Platform on AWS who want to connect a VPC (virtual private cloud) to the platform's endpoint. Claude Platform on AWS is the offering that Anthropic operates and AWS Marketplace bills, and its base URL has the form `aws-external-anthropic.{region}.api.aws`.